**The browser says yes, the connection still fails**

Noor set up BigQuery access for her data team in Claude Desktop on third-party inference. A teammate approves Google's consent screen without trouble, yet the connection fails, and `main.log` on his device shows `client_secret is missing`.

That message after a successful browser sign-in means the server's entry has no **Client secret**. Google's token endpoint requires the secret even for a **Desktop app** OAuth client. Noor enters the secret of the client named in **Client ID** and sets **Authorization server** to `["https://accounts.google.com"]`. She can do so in the Enterprise Admin Console, or, with MDM or a bootstrap server, in the `managedMcpServers` entry:

```json
{
  "name": "BigQuery",
  "transport": "http",
  "url": "https://bigquery.googleapis.com/mcp",
  "oauth": {
    "clientId": "CLIENT_ID.apps.googleusercontent.com",
    "clientSecret": "GOCSPX-YOUR_CLIENT_SECRET",
    "authorizationServer": ["https://accounts.google.com"]
  }
}
```